Rafael inherited an Agent SDK app whose launch script exports a variable that silences Claude Code's prompt for dangerous deletes. He saw no startup message about it and concluded the safety prompt was still active.

That conclusion is unsafe. An Agent SDK app that doesn't pass the `stderr` option never sees the notice for `CLAUDE_CODE_EVEN_MORE_DANGEROUSLY_SKIP_PERMISSIONS`, while Bash `rm` and `rmdir` commands on critical paths may still run unprompted in `bypassPermissions` mode (Claude Code v2.1.311 or later). Passing `stderr` lets him read the line.

When the line is missing for another reason, there are three things to verify: the variable is set in the launch environment, the session is able to enter `bypassPermissions` mode, and `claude` isn't running inside another session. Since `rm -rf ~` could run unasked, the variable belongs only in an isolated environment he can afford to lose.